An invoice-parsing service shares a cluster with dozens of unrelated apps. Its developer has registered the cluster as a trusted token signer with Anthropic and now needs to say that only the parser's tokens get Claude API access, as which identity, and for how long.

That statement is a federation rule (`fdrl_...`) in Workload Identity Federation. A rule binds a federation issuer, the registered identity provider, to a service account, the non-human identity that calls act as. It defines three things:

- **Match:** the conditions an incoming JWT must satisfy.
- **Target:** the service account a matched JWT maps to.
- **Authorization:** the OAuth `scope` on the minted token, along with its lifetime in `token_lifetime_seconds`.

The developer writes match conditions describing the parser's token, targets the parser's service account, and picks the scope and lifetime.